A CI job or script that needs Claude Code's deep cloud review has no interactive session in which to type `/code-review ultra`. What it needs is a command that waits for the remote review to end, puts findings on stdout, and keeps progress output on stderr so that stdout can be parsed. Claude Code provides this for the research preview ultrareview feature, running the same review under the same authentication and usage-credits configuration, through the `claude ultrareview` subcommand.